A hearing-aid fitting app asks Claude for adjustment suggestions in a predictable JSON layout. Its developer assumes that every part of a request is protected equally, so she builds the layout description from each patient's audiology record.

That assumption is wrong for schemas. The Claude API features that enforce a layout are structured outputs and tools with `strict: true`. Both compile the JSON schema into a grammar, and that grammar is cached separately from message content. Cached schemas don't receive the protections for protected health information (PHI) that prompts and responses receive, even in an organization with HIPAA readiness, Anthropic's arrangement for processing PHI.

She can keep using structured outputs, but the schema definition must never contain PHI. She writes one generic schema for all patients and puts each person's audiology record in the message content, where HIPAA safeguards protect it.